After an update, a Windows developer opens the mode menu in the Claude Code extension for VS Code and can't find "Edit automatically". Her usual keyboard shortcut for jumping to Claude isn't the listed one anymore either.

Both changes came in Claude Code 2.1.335. The mode once called "Edit automatically" is now named "Accept edits", which matches the name used in Desktop and in the terminal.

The Windows shortcuts moved because Windows itself takes Ctrl+Esc and Ctrl+Shift+Esc. The extension's bindings on Windows are now Alt+Y to focus Claude and Shift+Alt+Y to open a new tab. She picks "Accept edits" from the mode menu to get the mode she was looking for, and presses Alt+Y to move to Claude.